A default model for an organization or role can be enforced as a fixed default, meaning that whatever model a member picked is reset when a new conversation begins. Claude's compliance activity feed (`GET /v1/compliance/activities`) shows whether this enforcement applies through the boolean `override_user_selection` on `org_model_default_updated` records. In this excerpt, the default was set and is enforced:

```json
{
  "type": "org_model_default_updated",
  "action": "set",
  "override_user_selection": true
}
```